**No outbound network, but the tool needs exchange rates**

A travel budgeting app runs Claude's scripts in its own container with outbound traffic blocked. Arithmetic and local file work succeed, yet every currency conversion fails because the rates come from an outside service.

This setup is self-managed sandboxed execution of programmatic tool calling, the pattern where Claude calls tools from code it writes. From Claude's perspective it is the same as client-side direct execution: Claude gets a code execution tool plus a description of the available functions. The difference is that the code runs in a sandboxed container with security restrictions, such as no network egress.

Tools that require external resources therefore need a protocol for running tool calls outside the sandbox. The app has to pass the exchange-rate call out of the container, run it where the network is reachable, and hand the result back in.